Asked to insert rows, update or delete data, or change a schema, the Claude Code `db-reader` subagent is instructed to explain that it has only read access. Its job is limited to running SELECT queries. Those instructions come from its system prompt. Behind them stands a second layer, a `PreToolUse` hook that blocks Bash commands containing common SQL write keywords and works as a backstop. Other writes pass that hook, so the connection should use a read-only database user.